Two complaints reach Aiko, who runs her lab's build machines. A long job started by a helper agent was cut off at the one-hour mark. A session that was merely waiting for a researcher's reply was killed and logged as a failure.

Claude Code 2.1.260 addressed both. It removed the one-hour time limit on background commands started by subagents. Those commands run until they exit or are stopped, matching the main session.

The release also changed the self-hosted runner's `--kill-session-after-min` option. A session that is only waiting on its user is released instead of being killed and reported as a failure. A released session is paused, and it is resumable on the next message, so the researcher can pick it up by replying.